**Claude in Slack says "Still waiting for available capacity." Did my request fail?**

No, it's in line. The full message Claude Tag posts in the Slack thread is "Still waiting for available capacity — your request is queued and will start automatically. Replies in this thread are picked up automatically." It means a session, the run of work Claude does for your request, was created and is waiting for capacity to run it. Normally the session begins by itself within a few minutes, and you don't need to resubmit anything.

The timing is different if your organization runs Claude's sessions on its own infrastructure. There, the wait continues until that infrastructure starts the session.